**Beginner question, sorry: what are my choices for authenticating to Claude Platform on AWS from Python?**

You have two. The first is SigV4, AWS's request-signing scheme: the client resolves your AWS credentials through the standard chain and requests are signed with them. The second is a short-term API key, meant for cases where SigV4 isn't practical, such as a browser or a simple script. You mint the key with the token-generator package for your language and pass it as `api_key`. It is valid for at most 12 hours, and less if the requested duration or the underlying credential ends sooner.

```python
from anthropic import AnthropicAWS

sigv4_client = AnthropicAWS()            # AWS credentials resolved by the client
key_client = AnthropicAWS(api_key="...") # short-term API key
```

The region and workspace ID remain required; here they come from `AWS_REGION` and `ANTHROPIC_AWS_WORKSPACE_ID`.